**stderr from my `claude -p` run says some settings "did not load" and others "were skipped". What's the difference, and how do I recover?**

"Did not load" covers the whole source. Nothing in it is in effect for that Claude Code run, including hooks, permission rules and sandbox settings, though environment variables it already set can stay. A sample cause looks like this:

```text
/home/you/.claude/settings.json (cleanupPeriodDays): Expected number, but received string
```

"Were skipped" is narrower: only the listed entries, such as an invalid permission rule, are dropped, and the rest of that source stays in effect.

To recover, fix each problem listed and start Claude Code again. Settings sent with `applyFlagSettings`, which appear as SDK inline settings, are different: send them again instead.